**My open-run counter hits zero while threads are still busy**

*I follow dynamic workflow runs in a Claude Managed Agents (beta) session, and I drop a run from my set when `workflow_run.error` comes in. Is that wrong?*

That is the bug. A run, meaning one execution of a dynamic workflow that the agent started, opens at `workflow_run.created` and closes at `workflow_run.status_ended`. A `workflow_run.error` event is not the end of a run, so its ID has to stay in your set until the end event arrives. With the Python SDK:

```python
open_runs: set[str] = set()
for event in stream:  # the session's event stream
    match event.type:
        case "workflow_run.created":
            open_runs.add(event.workflow_run_id)
        case "workflow_run.status_ended":
            open_runs.discard(event.workflow_run_id)
```

How the run finished is in `result.type` on the end event.